**One shared WebSocket: how the MCP tunnel client uses the network**

A Claude Enterprise MCP tunnel is built on connections that start inside your network. The tunnel stack needs DNS and outbound access, and no inbound firewall rule is opened for it. Its traffic to Anthropic uses TCP port 443: the setup component, `setup`, calls `api.anthropic.com`, and the tunnel client, `tunnel-client`, keeps long-lived connections to `elm.relay.anthropic.com` and `maple.relay.anthropic.com`.

The tunnel client connects over WebSocket, and all calls share the connection. This affects any forward proxy (a server that relays outbound traffic) on the path. Suppose the proxy closes a connection after a fixed time or a fixed volume of data. Every call on that connection ends when it closes. The network team should therefore set no time limit and no size limit on the tunnel client's connections.

A proxy that intercepts TLS forces a choice between two arrangements. It can exempt the tunnel client from interception, or it can inspect all connections. Under full inspection the proxy handles the WebSocket messages to the two relay hostnames, so it has to allow binary messages of up to 128 KiB and forward each binary message, ping and pong without added delay. It must also allow the WebSocket upgrade over HTTP/1.1 and pass the `Authorization` and `X-Relay-*` headers unchanged.

Full inspection gives the proxy considerable power as well. It can read both tokens, the connect token and the setup token, and it can send requests of its own to your MCP servers.